**My app runs Claude through Amazon Bedrock and people keep asking it what time it is. Can it tell them on its own, or do I need to add something?**

You need to add a tool. Claude doesn't have access to real-time information such as the exact current time, so give it a tool like `get_current_datetime`, a function your server runs when Claude requests it. Your server then returns the output to Claude as a tool result.

The Claude Academy Amazon Bedrock course shows this working. The user asked "What time is it?", the tool result came back as "2025-04-03 12:54:00" with status "success", and Claude answered: "The current date and time is 2025-04-03, 12:54:00." The tool supplied the timestamp, and Claude formatted it as a natural response.